**Permission prompts under `iosSimulatorEnabled`**

`iosSimulatorEnabled` shows the iOS Simulator in Code in Claude Desktop on 3P (third-party), on macOS 15 or later with Xcode, and its tools prompt differently by mode and action. Builds and launches ask for permission. In Auto mode, which is the default unless `autoModeEnabled` is `false`, a safety check decides instead. Bypass mode never asks. Taps and typing do not ask either, once they have been allowed.